**Copy-pasting the same sandbox setup for every new agent feels wrong**

*I've got a report writer working on Claude Managed Agents, and a code reviewer is next. Both need an identical sandbox. Am I supposed to duplicate it inside each agent's config?*

There is nothing to duplicate, because the sandbox isn't described in the agent config at all. It belongs to the environment config, a separate object that is reusable across agents. Define it once, and both the report writer and the code reviewer can use it.

Each agent keeps its own agent config for tools, skills, model and system prompt. What they share is the sandbox definition. For hosted environments, Anthropic still provisions a sandboxed container per session, meaning per run.